Back-end polling is a security pitfall in signing in with Claude (beta), the feature for logging in to an application with a Claude account. It concerns desktop, mobile, and CLI apps that wait for the sign-in's result. Such an app must not get the result from the developer's back end, whether by polling or in another way. If it does, someone else could sign in as the user.